**Why Chunks Need Context: An Introduction to Contextual Retrieval with Claude**

A retrieval-augmented generation (RAG) pipeline splits source documents into smaller pieces, called chunks, and stores them so they can be searched later. Splitting has a side effect. Once a piece of text is cut out and placed in a vector database, it carries no record of which document it came from or how it relates to the sections around it. Retrieval accuracy can suffer because the information that would make the chunk findable stayed behind in the rest of the document.

Contextual retrieval, a technique taught in Claude Academy's course on Claude with Google Cloud's Vertex AI, targets exactly this loss. It improves RAG accuracy by restoring the link between each chunk and the broader document.

The technique works as a preprocessing step that runs before anything is inserted into the retriever database. Each chunk is sent to Claude together with the original source document and a prompt asking for context. Claude replies with a short snippet that "situates" the chunk, meaning that it describes where the chunk sits within the larger document.

Consider a report with a section on software engineering that refers to a 2023 incident. Read alone, that section says nothing about the rest of the report. Given the full document, Claude might write a snippet explaining that the section belongs to a larger report about a cross-discipline group, and that the incident ID it mentions also appears in the Cybersecurity Analysis section. Both statements depend on knowledge that the isolated chunk did not contain, and both now travel with the chunk into the index.